**Q: Shortlisting Claude models for a coding agent on a tight budget. The bigger model is out automatically, yes?**

Keep it on the list, and test it at reduced effort. Per-token price lists do not predict how models rank once you measure cost per completed task, which is the unit that matters. On one coding subset in Anthropic's runs, a model with twice the token prices of the tier below it, run at `low` effort, matched that lower model at its default effort for about 7% more per solved task. Double the token price produced nothing close to double the task cost there. That figure is directional, so price each candidate on your application's own traffic before choosing.